`/branch` in the Claude Code CLI copies the transcript up to the point where you ran it and switches the running process to write to the copy. Because the process stays the same, any "Allow for this session" permission grants you gave earlier still apply in the branch. `--fork-session` behaves differently when it forks into a separate process: that new process starts without the grants, and you approve them again there.